**Installation values and targets for Plugins in the Claude API**

An organization-owned Plugin in the Claude API has installation settings, which say which members it is for and are set for the whole organization or for one RBAC Group. The two possible targets appear as `PluginTargetOrganization` and `PluginTargetRBACGroup`, and the type that is one or the other is `PluginInstallationTarget`. Four strings express an installation preference:

```
"auto_install"
"available"
"not_available"
"required"
```

These four make up the type `PluginInstallationPreference`.